**Our nodes use the ordinary container runtime. Does `cma-sandboxes` bring gVisor along when I install it?**

No, your cluster has to provide it. The `cma-sandboxes` Helm chart for Claude Managed Agents (beta) runs every session pod under gVisor and behind the chart's network policies, and it gives each pod a separate filesystem and resource limits. That isolation rests on three things that must be in the cluster before you install:

- nodes that run gVisor;
- a network plugin that enforces NetworkPolicy;
- the Agent Sandbox controller, which on Google Kubernetes Engine (GKE) is the Agent Sandbox add-on.

The chart's install guide on GitHub gives the setup steps for GKE, Amazon EKS, and other clusters.